Reading a Zoom account's settings and changing them each have an `:admin` scope and a `:master` scope. For reading, the options are `account:read:settings:admin` and `account:read:settings:master`; for changing, they are `account:update:settings:admin` and `account:update:settings:master`. The Zoom plugin, a partner-built Claude plugin for planning, building and debugging Zoom integrations in Anthropic's knowledge-work-plugins repository, lists these in the Accounts table of its granular OAuth scopes reference.